**Finding out when an MCP access token expires**

To see how long ago an access token was issued, how soon it expires, or which issuer, audience, subject and scopes it names, use the MCP Inspector TUI. Its **Auth** tab, opened with `a`, shows those claims decoded from the token, with issued-at and expiry given relative to the current time. Treat them as a reading of the token's contents, because the Inspector decodes these claims without verifying them.